A travel-booking site wants its Access Transparency verification results on an internal dashboard, and a developer is about to write regular expressions over the terminal output.

`axt-verify`, Anthropic's open-source verifier for the Access Transparency transparency log (beta), already has a machine-readable form. Passing `--json` produces the same report as one JSON object on each line. The report contains:

- the organization's log origin
- the tree size and root hash of the checkpoint (the signed log statement) that it verified
- the tree size that the append-only check started from
- a count of events by outcome

Every event gets one of four outcomes. Verified means a leaf, or log entry, rebuilt from the served event is committed at the event's index in the signed log. Pending means the index is beyond the latest published checkpoint. Not logged means the event was served without an index. Failed corresponds to exit status `1`.